**Q: I heard that `roles/aiplatform.user` is too broad for the Claude Security action's service account on Google Cloud. Is that so, and what replaces it?**

It is so, because `roles/aiplatform.user` can also run code in your project. The Claude Security plugin's CI guide has you create a custom role, `claudeSecurityPredict`, holding only `aiplatform.endpoints.predict`, and grant it to the service account:

```bash
gcloud iam roles create claudeSecurityPredict --project=PROJECT_ID \
  --title="Claude Security plugin" --permissions=aiplatform.endpoints.predict --stage=GA
gcloud projects add-iam-policy-binding PROJECT_ID \
  --member="serviceAccount:SERVICE_ACCOUNT_EMAIL" \
  --role="projects/PROJECT_ID/roles/claudeSecurityPredict"
```

Check one organization policy as well: the constraint `constraints/vertexai.allowedPartnerModelFeatures` must not allow `web_search` for the project.